**Q: We were about to merge two codebases into a monorepo just so a Claude Managed Agents session could see both. Is one repository per session really the cap?**

It isn't, so the merge is unnecessary for this purpose. One session can mount several GitHub repositories, each as its own session resource with its own `mountPath`, the location where that repository appears. For instance, `https://github.com/org/frontend` can sit at `/workspace/frontend` while `https://github.com/org/backend` sits at `/workspace/backend` in the same session. In the Anthropic Java SDK, where Managed Agents is under `client.beta()`, every repository gets a separate `BetaManagedAgentsGitHubRepositoryResourceParams` with its `url`, `mountPath` and `authorizationToken`, and for a list you wrap each one in `SessionCreateParams.Resource.ofGitHubRepository(...)`.